**Can Claude Opus 5.6 or Claude Fable 5.1 act as the advisor when `claude-fable-5-2` is the executor?**

No. The advisor tool pairs an executor, the model carrying out the task, with an advisor model that it consults. When the executor is Claude Fable 5.2, exactly two advisor ids are accepted:

- `claude-fable-5-2`
- `claude-mythos-5-2`

Any other model is excluded, `claude-opus-5-6` and `claude-fable-5-1` among them. Claude Mythos 5.2 is available only to organizations verified through Anthropic's verification programs, so without that access your advisor is `claude-fable-5-2`. This restriction is a breaking change from Claude Fable 5.1: when you update the executor's id during a migration, check the advisor's id in the same edit.